**Q: Do I run one pass with Claude to tag entities and a second pass to find the relations, like a classic NLP pipeline?**

One call per document covers both. In the classical setup, named-entity recognition (NER) tags spans of text with labels such as PERSON, ORG and LOC, and relation extraction then classifies pairs of those spans into relation types. Each traditionally requires labeled training data for every domain. The Claude Cookbook guide "Knowledge graph construction with Claude" collapses the two stages into a single Claude call using structured outputs: a Pydantic model holding both an entity list and a relation list is passed to `client.messages.parse()` in the Anthropic Python SDK. The guide runs that call on `claude-haiku-5-5` with no training data.